**Our app fires off a lot of Zoom API calls at once. What pattern does the Zoom plugin for Claude suggest for that kind of volume?**

A request queue. The rate-limiting guide in the partner-built Zoom plugin (Anthropic's knowledge-work-plugins repository) lists it as Strategy 3, intended for high-volume applications making many concurrent requests. The class is `ZoomRateLimitedQueue`, and it has two constructor parameters:

```javascript
constructor(requestsPerSecond = 10, minDelayMs = 100) {
  this.queue = [];
  this.running = 0;
  this.maxConcurrent = requestsPerSecond;
  this.minDelayMs = minDelayMs;
  this.processing = false;
}
```

Despite its name, `requestsPerSecond` is stored as `maxConcurrent`, so it caps how many requests run at the same time. `minDelayMs` is the pause taken after each request is dispatched, and it is also the interval the queue sleeps while every slot is busy.